**IDs present, details blank: Claude Tag events under a customer-managed key**

In an organization that uses a customer-managed encryption key, or that couldn't be checked for one, an empty field in a Claude Tag credential or rule event reveals nothing about the change. The Activity Feed keeps the event's IDs and empties fields like `hosts`, `methods`, and `updated_fields`, whatever was edited. Secrets and the text of path prefixes and path patterns are absent for every organization, with or without such a key. This applies to the `ccr_agent_proxy_credential_` and `ccr_agent_proxy_rule_` events. Access to the Claude Tag API, a beta, is restricted to Claude Enterprise.